The Rate Limits API lets a program read a Claude Console organization's rate limits and set limits for its workspaces, and a Console Admin API key is able to call it. The same key can also read the organization's IP allowlist. The endpoints that provide the IP allowlist are in beta.